The Model Context Protocol (MCP) is often mistaken for tool use, and that is a misconception. The two are complementary but different concepts. Tool use describes Claude calling functions to accomplish tasks. MCP concerns who provides those functions: the developer does not write them, because someone else has already implemented them in an MCP Server.